**More than joining and leaving a Zoom meeting in Electron**

Some desktop products need more from Zoom than entering and exiting a meeting. They call for modules such as recording, participants, share and raw data, along with meeting controls that feel native inside the app's own workflows. When a developer with those needs ships the desktop app with Electron, the matching flow in the Zoom plugin, a partner-built Claude plugin in anthropics/knowledge-work-plugins, is the Electron Meeting Embed use case.